Hiro is designing an internal dashboard for a game studio that sends dialogue drafts to Claude in bulk. He needs to choose table columns for tracking each job and has been guessing at what information comes back.

The jobs are batches in the Message Batches API, which processes Messages requests asynchronously, and the batch object itself supplies his column list. In the example output of the Claude Cookbook's batch processing tutorial (October 8, 2024), the Python SDK call `client.beta.messages.batches.retrieve(batch_id)` returned a `BetaMessageBatch` object with nine fields:

- `id`
- `cancel_initiated_at`
- `created_at`
- `ended_at`
- `expires_at`
- `processing_status`
- `request_counts`
- `results_url`
- `type`

The value of `type` was `message_batch`. Hiro can print the retrieved object to see all nine at once, as the tutorial does, or read one field as an attribute, such as `processing_status`.